**CodeRabbit: A Code Review Platform Powered by Claude**

CodeRabbit is a code review platform that is powered by Claude and listed in the Claude Marketplace. Its listing presents it as a collaborative AI platform for software engineering teams that need to understand, validate and trust AI-generated code at scale, with the aim of turning that code into production-ready software.

Claude powers two parts of the product, which CodeRabbit calls its context engine and its review harness. Claude works directly inside a team's Git environment, its IDE (integrated development environment), Slack and its ticketing tools, and it is grounded in that team's own codebase and conventions.

Two of the platform's functions correspond to the goals of understanding and validating code. For understanding, CodeRabbit supplies semantic diffs, logic diagrams and visual walkthroughs of changes generated by AI agents, so that a team can comprehend what AI shipped. For validation, it runs AI code review on every pull request (PR), which is a proposed change submitted for review before it is merged, in order to catch critical bugs before they reach production. This review is described as agent-agnostic, meaning that it is not tied to one particular coding agent. The Claude Marketplace listing claims that CodeRabbit's review is the most thorough and that it catches "critical issues that others miss"; that comparison is the listing's own claim.